**Q: What are those "hint" flags on MCP tools for, and what happens if I leave them off?**

They are tool annotations, which the `build-mcp-server` skill's tool-design reference (`mcp-server-dev` plugin) describes as hints the host uses for UX. It lists four:

- `readOnlyHint: true` means no side effects, and the host may auto-approve.
- `destructiveHint: true` means the tool deletes or overwrites, and the host shows a confirmation dialog.
- `idempotentHint: true` means safe to retry, and the host may retry on a transient error.
- `openWorldHint: true` means the tool talks to the external world, such as the web or APIs, and the host may show a network indicator.

All of them default to unset, in which case the host assumes the worst case.